How long will a full test take? Mei, a data scientist, has half an hour before a demo and wants to check her document-answering pipeline first. The Claude Cookbook guide "Retrieval augmented generation" (July 2, 2024) gives a reference point. Its end-to-end evaluation with re-ranking, where Claude reorders the retrieved documents before an answer is generated and judged, ran 100 questions with Claude 3 Haiku generating and Claude 3.5 Sonnet judging.

The recorded run averaged about 6 to 7.5 seconds per question, or roughly 10 minutes in total. It printed running accuracy every 10 questions:

```
Processed 20/100 questions. Current Accuracy: 0.9000
```

Those lines let Mei follow the trend before the run ends. The timings belong to those two models. The guide warns that running the evaluations in full may hit rate limits depending on usage tier, and it suggests skipping the full end-to-end evaluation to conserve tokens.